**Q: Surely the worker inside each session container needs `ANTHROPIC_ENVIRONMENT_KEY` to talk to Anthropic? I was going to forward it.**

Leave it out. For Claude Managed Agents self-hosted environments, the environment key grants access to every session in that environment, so a container serving one session would hold access to all the others. The key stays with the orchestrator, which uses it to poll the work queue.

What the container gets is `ANTHROPIC_WORK_SECRET`, set from the claimed item's `work.secret`. That per-session credential is all the inner worker needs, provided you run `ant` CLI 1.32.0, Python SDK 1.5.0, TypeScript SDK 0.125.0, Go SDK 1.72.0 or later.